`/maker-setup` is a slash command in the cwc-makers plugin, which lives in the anthropics/claude-plugins-official GitHub repository. Its definition is the file `commands/maker-setup.md`. The command onboards a Code-with-Claude Makers Cardputer in three parts: it fetches the build-with-claude repo, flashes firmware onto the device, and installs the Claude Buddy apps. Its instructions begin from one assumption about the hardware, namely that the user has a Cardputer-Adv from claude.com/cwc-makers and that it is plugged in over USB-C.